Some Model Context Protocol (MCP) servers require credentials for authentication, so those credentials need a place to be kept. OAuth tokens are one case: on a self-hosted Claude Managed Agents server they are saved as an `mcp_oauth` credential. The Claude Managed Agents feature that holds credentials for MCP servers is called a vault.